`claude auth login` can also move a developer to their own account after their Claude Code sign-in to an Enterprise Admin Console organization has ended. The developer runs the command in the terminal and selects their own account, which works only if the computer's managed settings allow that account. Once the developer uses their own account, or signs out, the organization's console settings no longer apply to Claude Code on that computer.